**When I merge reference and query cells for scArches model surgery, I should tag them in a column called "batch", right?**

No. In the model surgery workflow of the scArches guide, part of the scvi-tools skill in Anthropic's bio-research plugin, the column that carries this batch information is named `dataset`. Reference cells get the value "reference" and the new cells (the query) get "query". The two AnnData objects are then joined with Scanpy's `sc.concat`, and `X` is copied into a `counts` layer:

```python
adata_ref.obs["dataset"] = "reference"
adata_query.obs["dataset"] = "query"

adata_combined = sc.concat([adata_ref, adata_query])
adata_combined.layers["counts"] = adata_combined.X.copy()
```

Here `sc` is `scanpy`. If you later retrain on `adata_combined`, the guide refers to these names through `batch_key="dataset"` and `layer="counts"`.